**January 5 and January 20, 2027 in Claude Code**

On January 5, 2027 UTC, people who use Claude Code with a Claude subscription or an Anthropic Console account lose the default ability to have Claude consult a second, stronger model during a task. An Enterprise organization whose billing goes through AWS Marketplace is the exception, and for it the change comes on January 20, 2027 UTC. What turns off on these dates is the deprecated advisor tool.